**Sharing an MCP Inspector with other people**

A team that wants colleagues to reach one MCP Inspector v2 instance has three suitable boundaries to choose from: a private network, an SSH tunnel, or a reverse proxy that authenticates users. Each provides real access control in front of a backend that can start processes. The setup to avoid in every case is binding a non-loopback address while token authentication is disabled through `DANGEROUSLY_OMIT_AUTH`.